**Design note: handling tool blocks from MCP and from programmatic calls in a Go service**

A Go service that uses both the MCP Connector and programmatic tool calling on the Claude API meets different block types for each, so this design gives each feature its own handler.

**MCP Connector (beta).** This feature uses the tools of an MCP server named in the request. Requests go through `client.Beta.Messages.New` with `anthropic.AnthropicBetaMCPClient2025_11_20` in `Betas`. The response content can hold both the call and its result, and a type switch separates them:

```go
for _, block := range response.Content {
    switch b := block.AsAny().(type) {
    case anthropic.BetaMCPToolUseBlock:
        fmt.Println("call:", b.ServerName, b.Name, b.Input)
    case anthropic.BetaMCPToolResultBlock:
        fmt.Println("result:", b.IsError, b.JSON.Content.Raw())
    }
}
```

The use block tells the handler which server and tool were involved and with what input. The result block reports failure through `IsError`, and `b.JSON.Content.Raw()` yields its content in raw form.

**Programmatic tool calling (not beta).** Here a custom tool sets `AllowedCallers` and sits beside the code execution tool. A call that is waiting on the service appears as a `ToolUseBlock`, and the handler must send another request to answer it. That request has a user message made up solely of `tool_result` blocks. It also passes the container id, held in a string `id`, as `anthropic.MessageCreateParamsContainerUnion{OfString: anthropic.String(id)}`. Leaving out the id causes the API to reject the request, so the handler stores it along with the pending call.